A systems administrator at a biotech startup has drafted a two-phase plan for Claude: company login this quarter, and automated account setup sometime later. She asks whether splitting the work is wise.

Anthropic recommends implementing single sign-on (SSO) and provisioning features at the same time, if possible, for a Claude or Claude Console organization. Provisioning is how users are added to the organization, and the method is chosen once SSO is configured. Invite only and JIT provisioning are available on Team plans, Enterprise plans and Console organizations. SCIM provisioning is limited to Enterprise plan organizations and eligible Console organizations, and a Console organization merged with a Team plan's parent organization doesn't have access to SCIM. She should pick the method her plan supports and, if she can, fold both phases into one rollout.